**Advisor output that must be passed back untouched**

Sometimes the advisor tool in the beta Claude Messages API delivers its output as an opaque string rather than readable text. Client code should leave that string alone: no parsing, no editing, and no attempt to look inside. When the value is returned to the API, it has to match what arrived character for character. The string is the `encrypted_content` field, and the block that holds it is `advisor_redacted_result`, one of the shapes found inside an `advisor_tool_result` content block.